The `/oss-review` skill in Anthropic's claude-for-legal ip-legal plugin tags each citation in its memo by origin. The tags are `[OSI]`, `[SPDX]`, `[FSF]`, `[SFC/SFLC]`, `[Westlaw]`, or the MCP tool name for citations retrieved from a connector; `[web search — verify]` for web-search citations; `[model knowledge — verify]` for citations recalled from training data; and `[user provided]` for license text read directly from the repo. Citations tagged `verify` carry higher fabrication risk, and the skill says "Never strip or collapse the tags."